# Timeline: two Slack channels during a Claude Tag replacement

Editing `slack` on `anthropic_beta_claude_tag_slack_channel` sits beside `terraform destroy` and deleting the block as one of three actions that destroy the resource. This timeline follows the outgoing and incoming channels through such a replacement in Anthropic's Terraform provider (Claude Tag API beta, Claude Enterprise only). It assumes Claude starts out on in the outgoing channel.

**Before any apply.** Open the outgoing channel in claude.ai and note configuration that Terraform can't show you, its plugin list for instance. That configuration will not carry over, and neither will sessions or memory. Export any transcripts you have to keep; they refer to the channel by its agent ID.

**Apply one.** Set `deletion_protection = false` and `enabled = false`. The second change is needed only because Claude is on in the outgoing channel.

**Apply two.** Put the incoming channel's IDs in `slack`. The outgoing channel is removed from Claude Tag, sessions and memory included, with no undo. An incoming channel that was already set up loses any of the five clearable settings (`enabled`, `instructions`, `model`, `environment_id`, `guest_policy`) missing from your block, as on any first apply.

**The gap.** The block still says `enabled = false`, so Claude is off in the incoming channel until the next apply.

**Apply three.** Set `deletion_protection = true` and give `enabled` the value the incoming channel should have.